Building a custom dashboard for every ad-hoc question created bottlenecks and slowed decisions at a company with 37+ international brands and operations in over 150 countries. It deployed Claude to change how 44,000 employees access and analyze business data. The company, as Anthropic's enterprise AI transformation guide for retail tells it, is L'Oréal, the world's largest cosmetics and beauty company.